**Case study: the approved editor who set off the allowlist alert**

A team stored Security posture activities from the Compliance API Activity Feed in its security information and event management (SIEM) system. It kept a list of the people who manage attestations, and it had built that list from email addresses, matching on `actor.email_address`. After one manager's address changed, her next attestation edit carried an address that the list did not contain, and she was flagged as an outsider.

The field behaved as designed. `actor.email_address` holds whichever address the person had at the moment the activity was recorded. Anthropic's sample rule therefore keys the list on `actor.user_id`, and the team rebuilt its list from `user_id` values under the name `allowed_user_ids`, a list kept in the SIEM:

```
type == "org_security_control_attestation_updated"
AND actor.type != "system_actor"
AND NOT (actor.type == "user_actor" AND actor.user_id IN allowed_user_ids)
```

The query, which is in no particular query language, covers attestations that are recorded, changed, saved again, or cleared. Exactly two kinds of actor pass without an alert: a `system_actor`, and a `user_actor` whose ID is on the list. Every other actor fires it.

To confirm that the rebuilt rule still caught real outsiders, the team asked a colleague who was able to attest, but who was not listed, to attest to a control and then clear the attestation. They picked the control with care. It had no attestation yet, and nobody relied on its result, which matters because a test attestation can change a control's result for as long as it stays uncleared. No alert appeared right away, and the team waited, since both the attest and the clear activities can take a while to reach the Activity Feed.